Someone building an internal route-notes summarizer at a courier cooperative is asked to list every condition that stands between the company and access to Anthropic's safeguards program.

For Enterprise Frontier Safeguards (EFS, in beta) on Claude Models on Google Cloud (Anthropic managed), an eligible organization gets access only after two things are true: the terms are accepted, and Anthropic has a record that the organization doesn't process protected health information (PHI). That record rules out HIPAA readiness for the organization.

One contract check belongs on the list first. A company that has both a Business Associate Agreement (BAA) with Anthropic and Legacy Zero Data Retention (ZDR) should use EFS in a new organization. It should not confirm that its current organization is free of PHI, whether in the Verification Portal or through its account team.